# Decision guide: choosing effort and thinking for Claude Haiku 5.5

Claude Haiku 5.5 is aimed at high-volume, latency-sensitive jobs such as classification, extraction and routing. In the Claude Messages API, `output_config.effort` sets how many tokens the model spends. All five levels work on this model, and `medium` applies when you send none.

**What kind of work is it?**

- Most work, agentic coding included: begin at `medium`.
- Chat, short tool tasks, or simple requests in large numbers: use `low`, the fastest and cheapest level.
- Knowledge work, longer agent tasks, or strict instruction following: use `high`.
- Something that seems to need more: use `xhigh` or `max` only if your evals show better quality, and at those levels measure Claude Sonnet 5.6 too, comparing performance, cost and speed.

**Is the agent prompt long?** Be careful with `low` in that case. With long agent prompts, Claude Haiku 5.5 at `low` is more prone to skipping a search, stopping early or leaving out a check.

**Do you want less thinking?** Thinking runs by default and takes part of the `max_tokens` allowance, so leave room for it. You can reduce it by lowering effort, or send `thinking: {"type": "disabled"}` when effort is `high` or below. Pairing that value with `xhigh` or `max` produces a 400 error; there, omit `thinking` or send `thinking: {"type": "adaptive"}`.

**Will effort vary between turns?** On supported platforms, a per-message `output_config` changes effort partway through a conversation. That option closes when thinking is disabled: a per-message `output_config.effort` at a different level returns a 400 error. Choose adaptive thinking for any Claude Haiku 5.5 conversation whose effort will change from turn to turn.